`group_by[]` breaks out the results of the Claude API's beta Get Connector Usage endpoint by `product`, `rbac_group_id` or `user_id`. It accepts at most 100 entries, and an unsupported dimension returns 400. Grouped rows carry the requested dimension values as additional fields and paginate through `next_page` just as ungrouped responses do. The endpoint is for Claude Enterprise organizations and needs the `read:analytics` scope.

```
GET /v1/organizations/analytics/connectors?date=2026-03-02&group_by[]=user_id
```